Before a drafted reply or invite is sent, a person should check it, and the recipient list most of all. When a conversation is high-stakes, its thread summary should be compared with the cited emails. Anything that leaves the organization stays under human oversight, and the add-in is covered by suitable Microsoft 365 permissions and Conditional Access policies. Together these make up the recommended practices for Claude for Outlook.